A `503` with the header `x-should-retry: true` from an installation-setting write in the Claude Enterprise Plugins API can mean that several writes for the same plugin arrived together. The server processes such writes one after another and can answer some with this status instead of applying them. Repeating the write is safe: wait a second or two and send it again. Sending a plugin's installation-setting writes one at a time is the recommended practice.